During busy hours, a ticket-resale help desk hands conversations from Claude Opus 5.6 to Claude Haiku 4.5. A function named `scrub_history` runs at each handoff and deletes the first model's reasoning, on the theory that foreign entries would either cost money or fail.

The function should go. Thinking blocks, the entries in a response's `content` that carry reasoning and an encrypted `signature`, should be sent back even when another model produced them. The Claude API drops the ones the current model can't read, and it doesn't charge for those. Some models can read each other's blocks, and scrubbing discards reasoning in those cases. Stripping the blocks yourself also loses a fallback credit.

At handoff, the help desk should change the model and leave `messages` alone, with each earlier response's `content` still in place as one unchanged assistant message.